A log of tool activity written by a hook in Claude Code's managed settings may be missing entries for refused tool calls. Since 2026-11-19, a call that was refused before its tool started no longer triggers one kind of managed hook, so that hook has no chance to record it. The hook type is `PostToolUse`, and Claude Desktop v6.28899.2 was the release that made the change.